An internal auditor worries that an assistant drafting accounting mappings might invent an account number or misspell a coin. The tres-erp-rule-suggestions skill in the TRES Finance plugin for Claude Code addresses this by requiring ERP rules to use only data that exists, drawn from files the skill writes after fetching the organization's data over MCP.

Each kind of value has a required origin. Names for `asset_class` must come from the verified list in `transaction_profile.txt`, spelled exactly. Account UUIDs must come from `chart_of_accounts.txt`. Wallet identifiers must come from `wallets.txt`. Values for `tags` must come from the tags section, and if no tags exist, the skill says not to create tag-based rules. The auditor can check any proposed rule by finding each of its values in the matching file.